The morning after a software company moved Claude Desktop to the Enterprise Admin Console, platform engineer Ivo got messages from colleagues asking why their linked tools wanted them to log in all over again.

That is how the migration works. It doesn't carry over the sign-in to any connector that asks users to click **Connect**, so users sign in to those again. If users sign in with the organization's identity provider (OIDC), every connector they had previously signed in to asks once more. For a server that accepts a token in a header, Ivo has an alternative: it can use a **Headers helper script** instead. For the remaining connectors, he can tell colleagues to click **Connect** when asked.